**Argo CD and the server API key change**

Argo CD, or any similar tool that manages your self-hosted Claude Managed Agents deployment on Kubernetes, can interfere when you replace the sample server API key. Its automated sync can undo your changes and restart what you stop. Disable the sync before the first step. Re-enable it only when two things are true: everything runs again, and the tool's source matches what you deployed.